Server tools and client tools on the Claude API differ in where execution happens. Anthropic runs a server tool inside the API; the response shows a `server_tool_use` block with `id`, `name` and `input` fields plus the result, and the developer neither executes anything nor sends a `tool_result`. A client tool runs in the developer's code and produces a `tool_use` block. That group includes user-defined tools and Anthropic-schema client tools such as the Bash tool.